# Case study: two failed starts of self-hosted Claude Managed Agents

An engineer needed three attempts to get the Docker Compose development stack of self-hosted Claude Managed Agents working. Both failures came from the state of his shell.

**First attempt.** His umask, the setting that governs permissions on new files, was `077` when he unpacked the release. Anything stricter than `022` strips execute permission for other users from the binaries, and the server container then can't start them. He set the umask and extracted again, where `<archive>` is the archive's name without `.tar.gz`:

```bash
umask 022
tar -xzf <archive>.tar.gz && cd <archive>/compose
```

**Second attempt.** Later he ran `docker compose up` in the terminal where he had exported `ANTHROPIC_BASE_URL` and `ANTHROPIC_API_KEY` to aim the `ant` CLI at his own server. Compose forwarded those values, and the server called itself where it should have called the Claude API.

**Third attempt.** From the `compose` directory, he put a prefix on each Compose command to keep the shell's values out:

```bash
env -u ANTHROPIC_BASE_URL -u ANTHROPIC_API_KEY -u ANTHROPIC_AUTH_TOKEN docker compose up --build -d
env -u ANTHROPIC_BASE_URL -u ANTHROPIC_API_KEY -u ANTHROPIC_AUTH_TOKEN docker compose logs -f cma-server
```

The first command builds and starts the containers, and the second follows the server's log. He waited for `msg="cma-server listening"`, pressed Ctrl+C, and probed readiness:

```bash
curl -s http://127.0.0.1:8400/cma-server/readyz
```

The reply contained `"status":"degraded"`, which is possible for a few seconds while the server's first checks run. A retry shortly afterward returned `"status":"ready"`. A lasting `degraded`, or `"status":"not_ready"`, would have meant more troubleshooting.